**Mixed audio versus one participant's audio in a Zoom meeting**

An application built on the Zoom Meeting SDK for Windows can get meeting audio in two forms. For the PCM mix of everyone, it overrides `onMixedAudioRawDataReceived(AudioRawData* data)`; for a single participant, it overrides `onOneWayAudioRawDataReceived(AudioRawData* data, uint32_t node_id)`. Both methods belong to `IZoomSDKAudioRawDataDelegate`. Saving the mix is simple in the Zoom plugin's Windows Meeting SDK skill: each callback opens `audio.pcm` in binary append mode and writes the buffer and its length.

```cpp
std::ofstream pcmFile("audio.pcm", std::ios::binary | std::ios::app);
pcmFile.write((char*)data->GetBuffer(), data->GetBufferLen());
pcmFile.close();
```